**OTLP endpoint URL** is the field of a Claude API OpenTelemetry destination that holds the base HTTPS URL of your observability platform's OTLP/HTTP endpoint. The URL must use a hostname, not an IP address. A path prefix is allowed, as in `https://gateway.example.com/otlp`. Leave `/v1/traces` off the end, because the API appends it. If the destination also has a **Traces endpoint URL**, the API uses that URL instead.